To measure how the whole system performs end to end in Anthropic's claude-cookbooks Retrieval Augmented Generation (RAG) cookbook, a user opens a terminal in the `evaluation` directory and runs one Promptfoo command through npx:

```
npx promptfoo@latest eval -c promptfooconfig_end_to_end.yaml --output ../data/end_to_end_results.json
```

Results are written to `../data/end_to_end_results.json`, and the config file driving the run is `promptfooconfig_end_to_end.yaml`.